**What a nonprofit should gather before asking Claude for a report**

A report grounded in real results depends on Claude seeing the records behind them. Useful records usually cover who enrolled and their demographics, how often they attended or engaged, and how they scored before and after the program. Volunteer or staff hours, satisfaction surveys and comments from participants or families belong in the upload too, along with financial figures such as revenue sources, expenses and cost per participant. These can arrive as XLSX spreadsheets, databases or documents, and they form the required context for writing an impact report with Claude.